30 MB, counted at 1,048,576 bytes per MB, is both the default and the ceiling for the file size limit in Claude Enterprise's Inference hooks (file checks are in beta). Smaller whole numbers down to 1 are accepted; fractions and anything above 30 are not. Only files that a file check covers are affected, and some uploads aren't covered. The value can be prepared in advance, while **Check files** is still off, in the field **Largest file size (MB)**.